# Comparison: Three Customer Reports on Claude Opus 5.5

Three testimonials on Anthropic's Claude Platform page describe the efficiency of Claude Opus 5.5. They measure different things, and each result is the customer's own claim from its own testing.

| Report | What was measured | Result for Opus 5.5 |
|---|---|---|
| Testing across GitHub Copilot CLI and VS Code | Tokens and steps | Among the fewest measured |
| Same report, VS Code only | Terminal tasks solved | More than Opus 5, in less than half the steps |
| Lovable | Steps and tokens in builds | A third to half fewer steps, significantly fewer tokens |
| Customer defaulting to medium effort | Output tokens | Matched Opus 5 on high effort with 20 to 25% fewer |

The first report makes two claims with different scopes. The token and step finding spans both tools, while the comparison with Opus 5 on terminal tasks is limited to VS Code.

Lovable's testimonial explains how the savings arise. It says that Opus 5.5 "gathers context once, makes fewer and more complete edits, and doesn't get stuck retrying." For Lovable builders, the company says, the outcome is faster builds with the same quality, whether starting from scratch or working on a live app.

The third report is tied to a specific level of effort, the setting that determines how hard Claude works on a task. This customer called Opus 5.5 "the first model we'd default to at medium effort" and added that on long, messy investigations it always came back with a clear, actionable answer.